A self-hosted sandbox in Claude Managed Agents (an environment with `config.type: "self_hosted"`) runs tools such as bash and file operations inside your own container, but it does not hide tool calls from Anthropic. The inputs given to each tool and the outputs it returns still flow to Anthropic's control plane. That flow is what lets the model see the results of the tools that ran on your side.